**Worked example: matching a developer's needs to the features of Pyright LSP**

Suppose a developer uses Claude Code on a Python project in which some functions have type annotations and others have none. She wants to learn about type problems without having to run the program. In the Claude marketplace she finds Pyright LSP, a plugin that integrates Microsoft's Pyright type checker into Claude Code. Its listing showed 109,778 installs.

She compares her needs with the plugin's four key features:

| Her need | Key feature of Pyright LSP |
|---|---|
| Examine types without running the program | Static type analysis without runtime execution |
| Hear about type errors as she works | Real-time type error detection and reporting |
| Get feedback on the state of her code | Code diagnostics and quality feedback |
| Cover the functions that lack annotations | Type inference for unannotated code |

Having installed the plugin, she opens one of her Python files and makes use of the type checking through ordinary requests to Claude. For the file in front of her, she types "check this file for type errors". For a broader question, she types "what type issues are in my Python code". Both phrasings come from the plugin's listing, which offers them as examples of the kind of thing a user can ask Claude when Pyright LSP is installed.